A production planner picks up a colleague's inquiry on Monday and needs to know where it stopped, what it is waiting for, and which approvals are already done.

The claude-for-manufacturing plugin's intake form tracks progress through Chain 1 (RFQ to quote) with three fields. `paused_at_step` is the step the inquiry is waiting at, or null while it runs. `waiting_on` is required when `paused_at_step` is set and says who or what, for example "Example Valve: answers to questions 2 and 5" or "estimator: Gate 2". `gates_passed` is required but may be empty; each entry has `gate` (1 to 4), `by` and `at`.

The planner should read Gate 3 entries closely. Such an entry also names the `lines` and `revision` it covered, and it covers nothing else.